**Dependencies for tracing Claude requests in Go**

Tracing Claude requests from a Go program that lacks the OpenTelemetry SDK takes two `go get` commands:

```bash
go get github.com/anthropics/anthropic-sdk-go/v2@latest
go get go.opentelemetry.io/otel/sdk go.opentelemetry.io/otel/exporters/stdout/stdouttrace
```

The second command adds the OpenTelemetry SDK and `stdouttrace`, the console exporter for printing spans, and programs that already use the OpenTelemetry SDK can leave it out. The first installs or upgrades the Anthropic Go SDK, whose path ends in `/v2`, to the latest version.